**Devices, locations and tags in the Zoom Rooms API reference**

The Zoom plugin in the anthropics/knowledge-work-plugins repository includes a rest-api skill, and that skill carries a reference file named `rooms.md`. The file is an inventory of Zoom Rooms API endpoints that mirrors the official Zoom API Hub OpenAPI document. It groups operations by tag, meaning an OpenAPI category, and gives each operation an HTTP method, a path, a summary and an operation ID. Every path is relative to the base URL `https://api.zoom.us/v2`.

Three of the groups differ considerably in size. Zoom Rooms Devices holds 2 operations, Zoom Rooms Location holds 10, and Zoom Rooms Tags holds 7.

The device group is small enough to learn in full. Both of its operations address one device inside one room, so both paths carry a `{roomId}` and a `{deviceId}`. Sending `DELETE /rooms/{roomId}/devices/{deviceId}` deletes a Zoom Room user device, and its operation ID is `deleteDevice`. Sending `PUT /rooms/{roomId}/devices/{deviceId}/app_version` changes the Zoom Rooms app version, under the operation ID `changeZoomRoomsAppVersion`.

The larger location group starts from a collection path, `/rooms/locations`. A `GET` on it lists Zoom Room locations (`listZRLocations`), and a `POST` adds a location (`addAZRLocation`).

Scopes are defined per operation and often use granular names, so `rooms.md` advises checking the API Hub operation page for the exact scopes before implementing any of these calls.